**Q: I'm new to MCP and trying to understand why MCP Apps exists. Servers could already send back results, so what was missing?**

A standard for user interfaces was missing. SEP-1865, the proposal created on 2025-11-21 that introduced MCP Apps, stated that the Model Context Protocol had no standardized way for servers to deliver rich, interactive user interfaces to hosts. Plain text and structured data were not enough for many use cases: those that needed visual presentation and interactivity were blocked by the gap. The proposal also warned that as more hosts adopted UI capabilities, the risk of fragmentation and interoperability problems would grow. MCP Apps was designed as an optional extension to MCP that closes this gap.